**Steering a Claude Tag thread**

Claude Tag, the current version of the `@Claude` Slack app, lets anyone in a channel reply in a thread to steer the work that Claude is doing there. The result stays where the team can see it and pick it up. Each thread has one persistent session that is shared with the channel, unlike the earlier Claude in Slack, which spawned a session per request. This sharing describes channels; one-to-one direct messages run on the user's own claude.ai account.